Tomás is a freelance translator on Claude Max who has watched AI change his rates and his daily routine. He assumes that a company survey would only ask about product preferences and would have no interest in how his livelihood has shifted. Anthropic Interviewer has a wider purpose than that. This Claude-powered research survey tool conducts detailed user research interviews automatically, and Anthropic uses the responses to gather data for analyzing the societal and economic impacts of AI. That purpose sits alongside learning what users want and need. An account like Tomás's, about work and income, speaks to the economic side of that analysis. Anthropic Interviewer runs on the Claude Free, Pro and Max plans and is not currently available for commercial products such as Claude for Work and the Anthropic API.